**Terminal too small for the ultrareview trust question**

When a terminal lacks room for the trust question and its warnings, or gives no row and column count, Claude Code's `claude ultrareview` exits with code 1 without starting a review. The message begins `Error: Workspace not trusted. This terminal ...`. One fix is a larger window or a terminal that reports its size, followed by a rerun. Another, available anywhere except the home directory, is accepting the workspace trust dialog once through `claude` in that folder, which stops later runs from asking.